To let Claude keep working while a test suite runs for minutes, a developer doesn't edit the tool's definition. What makes a call async on the Messages API is the application's reply, a `tool_result` block with `status: "running"`, and the request also declares the wait tool. So a tool such as `run_tests` keeps its three ordinary fields: `name`, a `description` reading "Run the test suite of one package. A run takes minutes.", and an `input_schema` that requires a `package` string. This is how async tools treat custom tools on Claude Opus 4.8 and newer models.